An agent in the openshell-policy quickstart can reach a route that posts events to its own session, one of four routes pinned to that session. The README in Anthropic's claude-quickstarts repository notes that the public docs leave unstated which event types a session token may post. It therefore warns operators against treating a permission policy on a tool running in the sandbox as a control independent of the agent, and gives `always_ask` as its example.